The Ubersuggest plugin for Claude includes keyword research among its capabilities. Its marketplace listing says this covers search volume, CPC (cost per click), SEO (search engine optimization) difficulty and paid difficulty. It also covers related keyword suggestions, Google autocomplete ideas, search intent and content ideas. Tools in the plugin's list include `keyword_metrics`, `keyword_overview`, `keyword_suggestions`, `google_suggestions` and `content_ideas`.